To keep humans in control while Claude configures an on-call workflow, every setup phase halts until a person approves it, and activation is held back until the last phase. Kicking the process off takes one message, `@Claude run the oncall-setup skill`, posted in the team's Slack incident channel or entered in a Claude Code session opened in the repository. This gated procedure is how Anthropic's On-Call Kit is set up.